An email assistant should let its user confirm each `send_email` call before anything goes out. For that kind of human-in-the-loop approval on the Claude API, the recommended design is a manual agentic loop, meaning your code drives the requests and tool execution. Custom logging and conditional execution lead to the same choice. Had the assistant only needed to catch tool errors or transform a tool's output on its way back to Claude, the beta SDK tool runner would have been enough.